**Deleting a metadata key from a Claude API user profile**

Leaving a key out of an update does not delete it from a user profile's stored key-value pairs, because updates are merged and unmentioned keys survive. Removal requires sending the key with an empty string as its value. Sending it with other text overwrites the current value. This is how the `metadata` body parameter behaves on Update User Profile (`POST /v1/user_profiles/{user_profile_id}`). To drop an illustrative key called `region_note`:

```json
{
  "metadata": {
    "region_note": ""
  }
}
```